The `messages` list of the Claude API accepts consecutive entries that share a role. When two or more messages in a row have the same `role`, the API combines them into a single turn. In this Anthropic Python SDK example, the two `user` messages count as one user turn.

```python
response = client.messages.create(
    model="claude-opus-5-6",
    max_tokens=1024,
    messages=[
        {"role": "user", "content": "My name is Alice."},
        {"role": "user", "content": "What's my name?"},
    ],
)
```